Where does the identity provider's OIDC JWT go when a workload requests an Anthropic token through Workload Identity Federation? It travels in a JSON body posted to `/v1/oauth/token` on Claude Platform, under the RFC 7523 `jwt-bearer` grant. The field for the JWT is `assertion`, and the fixed grant value goes in `grant_type`. Neither may be omitted, and the body must also name the rule to evaluate in `federation_rule_id` and the Anthropic organization in `organization_id`.

```json
{
  "assertion": "eyJhbGciOiJSUzI1NiIs...",
  "grant_type": "urn:ietf:params:oauth:grant-type:jwt-bearer",
  "organization_id": "<organization UUID>",
  "federation_rule_id": "fdrl_..."
}
```